**Q: My personal Claude Code rule says one thing and the repo's rule says the opposite. The project rule wins since it's more specific, right?**

You can't count on that. Claude Code does load user-level rules (your personal ones in `~/.claude/rules/`) before project rules (those in the repository's `.claude/rules/`), so the project rule shows up later in Claude's context. Load order isn't precedence, though: neither set overrides the other.

When a user rule and a project rule conflict, Claude may follow either one. Suppose your `preferences.md` asks for one naming style and the project's `code-style.md` asks for another; you could get either result. Edit one of the rules so that the two sets stay consistent.